Default numeric plausibility ranges in the clinical-note-extract skill, part of Anthropic's anthropics/healthcare repository, apply when the schema omits `range` for a variable. The skill describes them as sanity bounds, not normal ranges. A value extracted from a clinical note that falls outside its bounds is, in the skill's words, "almost certainly a unit or transcription error," and the instruction is to flag it rather than drop it.